Imports like these deserve review when a codebase leaves `anthropic` Python SDK 0.x for 1.x:

```python
from anthropic import ProxiesTypes, Transport
from anthropic._types import AsyncTransport, ProxiesDict
```

Every name in those two lines belongs to the set of exports that 1.x renamed or removed. The set also includes two names to search for on their own, `BetaBase64PDFBlockParam` and `READ_MAX_BYTES`.